**Conversation history on shared computers**

Conversation history in Claude Desktop is kept for each computer login and organization, not for each Claude account, when the app is managed through the Enterprise Admin Console. Choosing **Log out** doesn't delete it. Members of the same organization who share a computer login therefore see each other's conversations. The recommended setup is to give each user their own computer login.